If requests through a Claude Enterprise MCP tunnel install start failing immediately during a credential cleanup, check whether the install's certificate authority (CA) was just revoked. Any install still relying on that CA loses requests right away. Recovery comes either from replacing the CA or from having an Owner add it back. The behavior is the direct effect of revoking a CA that is still in use.